`ZoomCobrowse` is the object that the customer side of the Zoom Cobrowse SDK creates in the Zoom plugin's get-started example. The page loads the SDK script, fetches a JWT (JSON Web Token) from the site's own token server, constructs the object with `sdkKey` and `token`, and calls `startSession()`.

```html
<script src="https://cobrowse.zoom.us/sdk.js"></script>

<script>
async function startCobrowse() {
  const token = await fetch('/api/cobrowse-token').then(r => r.json());

  const cobrowse = new ZoomCobrowse({
    sdkKey: 'YOUR_SDK_KEY',
    token: token.jwt
  });

  const session = await cobrowse.startSession();
}
</script>
```